RAG, short for Retrieval Augmented Generation, addresses a specific situation in a Claude customer support chatbot: a large volume of static and dynamic context. Placing all of that information in the prompt can cause three problems, namely high costs, slower response times and reaching context window limits. In that scenario, RAG techniques can make the chatbot perform better and run more efficiently.